So that someone can always promote a replacement, a Claude for Government organization should have two or more people in its Primary Owner role. To add one, a Primary Owner opens Users and picks that role in the member's Role dropdown, unless directory groups set roles, in which case the change is made to the group in the identity provider. Tenant administrator, which manages the agency's whole tenant, is not one of the organization roles; those are User, Owner, and Primary Owner.